**Q: What comes back after creating a Claude Tag Bundle Domain, and what is `read_only`?**

The Claude API's beta endpoint `POST /v1/organizations/claude_tag/bundles/{bundle_id}/domains` returns a `BetaClaudeTagBundleDomain` object, which describes a Bundle's network rule. Its `type` is `"bundle_domain"`. It carries the rule's `id`, the `action` (allow or block), the `bundle_id`, the `match` that describes the covered requests, and two date-times: `created_at` for creation and `updated_at` for the last change. The boolean `read_only` is true when this API cannot update or delete the Bundle Domain.

```json
{
  "id": "apr_01SvpyRQK3nN6eH9uhRA7n1q",
  "action": {"type": "allow"},
  "bundle_id": "capp_011CZkZjLP1cWxj5EtMmdgbq",
  "created_at": "2026-12-01T17:00:00Z",
  "match": {
    "condition": null,
    "hosts": ["example.com"],
    "methods": ["GET", "HEAD", "OPTIONS"],
    "path_patterns": ["^/docs(/|$)"],
    "ports": [443]
  },
  "read_only": false,
  "type": "bundle_domain",
  "updated_at": "2026-12-01T17:00:00Z"
}
```